**Three hosts serve our Claude Enterprise MCP tunnel. After my test, only one logged the request. How many more calls do I make?**

There's no fixed number. Keep repeating the tool call until each host shows a new `request completed` line in the log of `mcp-proxy`, the tunnel stack's proxy. The same rule holds for several clusters: read the log on every one, because a successful call recorded in one place doesn't verify the others. On each line, check that `request_host` has the connector's hostname and that `status` is `200` or `202` at the time of the request. The exception is a procedure that names the install to test, in which case you check that install and don't need a new line everywhere.